Which day should the volunteer meeting move to? Hannah, who coordinates a remote nonprofit team, wants to put the question to a vote in Slack, then learn two separate things: what people chose, and how much of the team took part.

Geekbot, an assistant for Slack and Microsoft Teams that automates polls, surveys and team updates, can be connected to Claude. Its Claude marketplace listing includes four tools for polls:

```
create_poll
list_polls
get_poll_results
get_poll_participation
```

Results and participation have separate tools, which matches Hannah's two questions. By their names, `create_poll` covers setting up the vote, `list_polls` covers finding it among others, `get_poll_results` covers the outcome and `get_poll_participation` covers turnout. Her nonprofit needs a Geekbot paid plan for the Claude connection.